A finance partner asks a platform team for one exact figure: how many tokens will the language port consume? The team's report gives her a range instead.

That is by design. The feasibility prompt in Anthropic's Claude Code Migration Kit, `prompts/00-feasibility.md`, requires a "Cost & duration" section with a banded, order-of-magnitude token estimate derived from the surveyed repository. A precise number is forbidden "because precise predictions will be wrong and erode trust."

She can still see where the range comes from, since the drivers are shown explicitly: file count × review topology × referee price. The review topology is the set of roles applied to each unit of work: an implementer, two reviewers and a fixer. The report then lists estimated wall-clock and active-attention minutes for each step.